JWKS source modes are the ways a Workload Identity Federation issuer supplies its public keys to Anthropic. One of them, `discovery`, works only with a public issuer. For an Idira Secure Workload Access trust domain whose issuer Anthropic can't reach, `discovery` is therefore unsuitable, and the public keys have to be provided through another JWKS source mode before workloads federate to the Claude API.